A tool that Claude runs in Claude Code may break the first time it writes its cache or build output somewhere outside the folder where the session started. A program can also fail when it needs a host, meaning a website or server, that isn't permitted. In both situations the program wants a folder or host outside the defaults of Bash sandboxing, the Claude Code feature that limits where Claude's shell commands write and what they connect to.